**Where MCP sampling got its tool-calling design**

A developer who wants to see how tool calling in Model Context Protocol (MCP) sampling was designed at the point of acceptance can read a finalized proposal preserved for that purpose. It isn't updated when the protocol changes later, which means binding requirements come from the current MCP specification and its changelog. That record is the Standards Track proposal created by Olivier Chafik on 2025-09-30 and marked Final: SEP-1577, "Sampling With Tools".